**Quarterly reporting on existing holdings with Claude**

At quarter's end, someone responsible for a portfolio may need to show colleagues or clients how the holdings performed. Claude can gather performance and fundamental data for the positions through enabled integrations, analyze it, and present the results as an interactive dashboard. The holdings need not be technology stocks, since the condition is only that data on them is available. This sequence is Claude's portfolio performance review workflow, which follows the Retrieve, Analyze and Create phases.